**Seeing which levels add text to Claude's instructions**

Instructions for Claude in Claude Tag add up: the text from each settings level that sets them is joined together, starting with the broadest. Several levels can therefore be the origin at once. The Anthropic Terraform provider's `anthropic_beta_claude_tag_slack_workspaces` data source (public beta) records all contributing levels in joining order, broadest first, and returns an empty list if nothing contributes. The attribute that does this is `items.sources.instructions`, the only Attributes List among the members of `sources`.

```
items.sources.instructions   (Attributes List, read-only)
```